An HR systems analyst keeps a staff directory and wants it to react whenever a Zoom account is added, edited, switched off or removed. Zoom webhooks, which are real-time notifications sent to an endpoint, have a category of user events for this. The partner-built Zoom plugin in Anthropic's knowledge-work-plugins repository lists five in its webhooks reference:

| Event | Trigger |
|---|---|
| `user.created` | New user added |
| `user.updated` | User details changed |
| `user.deleted` | User removed |
| `user.deactivated` | User deactivated |
| `user.activated` | User activated |

Deactivation and removal are separate events, so the analyst subscribes to both `user.deactivated` and `user.deleted` to see each kind of change. The names go in the subscription's `events` array. The reference counts user lifecycle management among the uses of event subscriptions.